A research operations lead is about to let a dozen colleagues query youth survey data from Claude, and she asks whether someone could overwrite or delete records by accident. In the Cafeteria connector for Claude, which gives access to Cafeteria's responses from young consumers, the data tools are read-only. That includes the ClickHouse SQL option, which reads from documented Cafeteria tables. The connector has exactly one write action: it notifies the Cafeteria team about a custom table that the user asked for. Her colleagues can rank mentions, compare brands and run queries without changing the data, and the single action that writes anything is the notification that follows a user's own request for a custom research table.